# Decision guide: where to bring Claude Tag into a small Slack conversation

You're talking with one or two people in Slack and want Claude Tag, the `@Claude` app, to join in. The message you get tells you where to go next.

**You mentioned `@Claude` in a direct message (DM) that already existed.** Slack shows "Agents can only be added at the start of direct messages." and Claude stays silent, because the mention never reached it. Slack adds an agent such as Claude to a DM only at the moment the DM is created. That rule belongs to Slack, so your Claude admin has no setting to change. Pick one of two routes:

- To keep the same people involved, accept the notice's offer to move the conversation to a private channel that includes Claude, then mention `@Claude` in the new channel.
- To work alone, message Claude directly in a one-to-one DM.

**Claude says "Group DMs aren't supported yet. Try a channel or a 1:1 DM instead."** Claude can't answer in this group DM. Usually someone in it is from another company through Slack Connect, or your company runs Slack Enterprise Grid and the members share no workspace. Move the question to a channel or a one-to-one DM.

**Claude says "Your Claude admin has disabled sending direct messages to Claude."** DMs are off for the whole organization, and group DMs are included, so switching between DM types won't help. Use a channel, or ask an Owner of your Claude organization to turn DMs back on.

| Message begins | Channel | One-to-one DM |
|---|---|---|
| "Agents can only be added…" | Yes, the private channel Slack offers | Yes |
| "Group DMs aren't supported yet." | Yes | Yes |
| "Your Claude admin has disabled…" | Yes | Not until an Owner turns DMs on |